**Saved this morning, possibly not active until tomorrow**

An admin who attaches the company's own key to a live Claude Platform workspace shouldn't assume that the key is in use an hour later. When the workspace is already serving traffic, the delay after saving can reach a day. The attachment itself can't be reversed. This timing applies to the customer-managed key that you select under **Encryption key** in the Claude Console while setting up the Enterprise Frontier Safeguards beta.